A freelance developer is hired to build a language-tutoring app for iPhone and Android. The client insists that the call screen carry its own layout and branding, and also wants in-call messaging and written transcripts of lessons. He wonders whether his project fits a known Zoom build path.

The "React Native Video Sessions" use case in the partner-built Zoom plugin for Claude names three conditions for using its flow. The developer needs a fully custom user experience rather than the Zoom Meeting UI. The developer is building iOS/Android apps with the `@zoom/react-native-videosdk` package. And the app needs helper-based features such as chat, share, recording or transcription. His tutoring app matches the first condition through its branded screen and the third through chat and transcription, and building both mobile versions on `@zoom/react-native-videosdk` satisfies the second.